`Reveal` is the verb that Claude Platform on AWS uses for the IAM actions behind compliance review `GET` routes, in the `aws-external-anthropic` namespace.

| Action | Routes |
| --- | --- |
| `RevealAccountComplianceReviewCases` | `GET /v1/compliance/review/cases` and `GET /v1/compliance/review/cases/{id}` |
| `RevealAccountComplianceReviewNotices` | `GET /v1/compliance/review/notices` |
| `RevealAccountComplianceReviewItem` | `GET /v1/compliance/review/items/{id}` |

Since these names start with neither `Get` nor `List`, the `Get*` and `List*` wildcards do not match them.